The `quote-build` skill in Anthropic's Claude for Manufacturing plugin lists outside processing lead time as the fourth step in its delivery-date check. According to the skill, this lead time is easy to forget and is often the real constraint on the date. Its example is black oxide at five working days a lot, which it describes as "a week the machines cannot recover."